"It only pings a web address, it doesn't run anything local," argues a developer at a gym chain. Her class-scheduling plugin fires that ping through a hook and also adjusts a few settings in the staff member's app.

Both additions affect `reach`, the per-version value in the Plugins API (for Claude Enterprise organizations) that summarizes how far a plugin extends on members' machines and beyond. Provided the version is not already `remote`, either one makes it `privileged`. A hook of any type counts, including one that posts to a URL, and so do settings that the plugin applies to the member's app.

The reason is location. A privileged item that runs or takes effect does so where the member's session runs, which can be the member's own computer. Some items can still send data elsewhere from there, as her URL hook does. Reviewers should expect `privileged` for this version.